Since spring, a climbing-gym chain's spend sheet has shown rows starting with `chan_`, and its developer assumes they are bad data. They are ordinary project IDs. In a Usage and Cost Analytics API report grouped by claude.ai project, the `chan_` prefix marks the new projects experience.

Names for these IDs come from Get Project Usage in the Claude Enterprise Analytics API, requested with the Analytics API key already used for the report. Get Chat Project Usage is the counterpart for `claude_proj_` IDs. A project may come back from Get Project Usage with no name, so the sheet should tolerate a blank.

One more effect shows up after upgrades. A project that was upgraded to the new projects experience can appear under two IDs, which gives it two rows in a report. Project grouping is a beta feature for Claude Enterprise organizations with access to project tags.